Test objects have a place of their own in a bucket that you connect as customer-owned storage on Amazon S3 for the Enterprise Frontier Safeguards beta. They sit under `verify/`, and one of Anthropic's IAM roles writes, reads and deletes them and their versions, and lists object versions there. That role can also list `inventory/`, read the inventory report manifests in it, and read the bucket's configuration. Its name ends in `verify`.